If a Claude Code plugin stops loading, check whether it came from the community marketplace, because plugins installed from there may no longer load. That marketplace, which is a catalog of plugins hosted on GitHub at `anthropics/claude-plugins-community`, has been deprecated. Its name, the one written after `@` when a command refers to one of its plugins, is `claude-community`.